**Q: I read the privacy policy for Claude and I'm comfortable with it. So I'm cleared to upload my lab's data?**

Not on that basis alone. A privacy policy, whether for Claude or any other AI tool, tells you what the provider does with your material. It does not decide whether you are allowed to share that material.

For a scientist, that decision rests with your institution, your funders and the data agreements you work under, and their rules may be stricter than the policy. Check those before you upload anything.

If the data turns out to be off limits, the Claude Academy course AI Fluency for Scientists (beta) teaches how to get help analyzing sensitive data without sharing the data itself.